`levers.md` is the claude-api skill's catalog of latency levers, the kinds of change that can shorten a Claude API task. It sits under `shared/latency-optimization/` and serves the `latency-optimize` workflow. Each lever has its own heading, and the entry gives four things: what the lever is, when it suits, what it risks, and which docs page to fetch. An agent reads it at the heading for the lever in question, once that lever is actually being considered.